`logCobrowseSession(caseId, userId, role)` is an app-side function in the customer support co-browsing guide of the partner-built Zoom plugin (anthropics/knowledge-work-plugins), used to track and log all Zoom Cobrowse sessions. It builds a record with the case ID, the user ID, a role label (`'customer'` when `role` is 1, `'agent'` otherwise), a timestamp and `sessionType: 'cobrowse'`, then inserts it into the application's database.

```javascript
function logCobrowseSession(caseId, userId, role) {
  const log = {
    caseId,
    userId,
    role: role === 1 ? 'customer' : 'agent',
    timestamp: new Date(),
    sessionType: 'cobrowse'
  };
  
  database.sessions.insert(log);
}
```